# Questions and answers: joins, keys and clocks in Claude for Manufacturing

*What does the plugin mean by a handoff contract?*

Claude for Manufacturing, a plugin in the GitHub repository anthropics/claude-plugins-official, keeps a set of files in `shared/contracts/`. Every one describes the shape of data that one skill emits and another skill consumes. The contracts README argues that a chain of skills consists of the joins between its steps, not the steps themselves, and that wrong answers arise at those joins.

*Which contract do all the data-dependent skills read?*

They read `consolidated-dataset.md`, which the `data-consolidate` skill emits. It is used in chains 1 and 3, and `custom-connector` uses it as its mapping target.

*Why does an identifier appear in two forms?*

There are six join keys, and a field that holds any of them must carry the normalized key together with the verbatim value from the source system. The forms do different jobs. Records are joined on the normalized one, while people in the plant recognize and search for the verbatim one. A contract never carries just one of them. The ladder for these keys is documented in `skills/data-consolidate/reference/join-keys.md`.

*What happens when an export has timestamps without time zones?*

Such timestamps are called naive, and none is allowed across a contract boundary, since every timestamp has to carry its zone. The producer's first move is to resolve the value using the source clock declarations found in the `## Plant context` block. Where resolution is impossible, the field goes out marked unresolved instead of resting on an assumption. The file `skills/onboarding/reference/time-config.md` covers time handling.